**Read and write** is the level a GitHub repository starts at the first time it is granted in Claude Tag. An Owner or a Claude Tag admin can change it to **Read-only** in **Organization settings > Claude Tag**, under **Claude's access**. Two kinds of grant can't be changed: the **Every repository in** option, which covers all repositories in an account's installation, and repositories on a registered GitHub Enterprise host. Both are always **Read and write**.